# Code review: a Claude Code plugin setup script

A teammate submitted this shell script for setting up Claude Code plugins. The angle-bracket names are placeholders, and a marketplace is a catalog that Claude Code installs plugins from.

```shell
claude plugin add marketplace.anthropic.com
claude plugin install <plugin> --project
claude plugins remove <old-plugin>
```

**General comment.** When the `claude` binary gets a spelling it doesn't have, it answers `error: unknown command '<name>'` or `error: unknown option '<flag>'`. Inside a session, the counterpart is `Unknown command: /<name>`. The first two lines each trigger one of the shell errors.

**Line 1 has two problems.** There is no `add` subcommand directly under `claude plugin`, so the line fails with `error: unknown command 'add'`. Adding a marketplace takes `claude plugin marketplace add <source>`, while installing a plugin takes `claude plugin install <plugin>@<marketplace>`. The source is also wrong: `marketplace.anthropic.com` is rejected with `Invalid marketplace source format` or `That isn't a marketplace source`. The official marketplace's source is `anthropics/claude-plugins-official`.

**Line 2 uses a flag that doesn't exist.** `--project` produces `error: unknown option '--project'`. Write `--scope project`, and use the `<plugin>@<marketplace>` form.

**Line 3 needs no spelling change.** `claude plugins` is an alias of `claude plugin`, and `claude plugin remove` is an alias of `claude plugin uninstall`. The revision uses the base spellings only for consistency with the other lines.

Suggested revision:

```shell
claude plugin marketplace add anthropics/claude-plugins-official
claude plugin install <plugin>@claude-plugins-official --scope project
claude plugin uninstall <old-plugin>
```